**A short glossary for browsing the Anthropic SDK repositories**

**`fallbacks`.** The parameter through which refusal fallback, or falling back after a refusal, is configured on the server side of the Claude API. Programs that use it are included under `examples/` in every Anthropic SDK repository apart from Rust.

**Middleware registration.** One of two client-side topics in the refusal-fallback examples. The programs show how the middleware is registered in the language of that repository. Python, TypeScript, Java, Go, Ruby, C# and PHP have them; Rust does not.

**Fallback state.** The second client-side topic in those same examples, which show how code works with this state. The Rust exception applies here too.

**Major-version upgrade guide.** A change list for taking the SDK package itself across a major version. The copy kept in the SDK's own GitHub repository is the authoritative one.

**`MIGRATION.md`.** The upgrade guide of the Anthropic Python SDK, covering the move from 0.x to 1.x. It is found in `anthropics/anthropic-sdk-python`.

**Before/after code.** The way the Python guide presents its breaking changes: each one comes with code as it was written for 0.x and code as it is written for 1.x.

**Upgrade command.** The command that upgrades the Python package, which `MIGRATION.md` gives alongside the list of breaking changes.

The first three entries answer the question "how is refusal fallback written in my language?" The last four answer "what changes when my Python project adopts version 1.x of the SDK?"